Before each release, a CI job at a legal-intake startup should confirm that the backup models in its config are still valid for the primary Claude model. The developer queried model details with a `fallback-credit` beta and found nothing about backups in the response.

The Models API returns each model's permitted fallback models, the ones valid in a `fallbacks` list or a credit-redeeming retry, but only when the request carries a `server-side-fallback` beta. A `fallback-credit` beta alone leaves the field out. With the right beta sent, the job reads this field on `beta/models`:

```text
beta_model_info.allowed_fallback_models
```

The lookup works on the Claude API, Claude Platform on AWS and Claude Models on Google Cloud (Anthropic managed). It doesn't reveal the routing that `fallbacks: "default"` uses, which the Models API doesn't publish.